`httpx.post` makes the pushed authorization request in Python for Sign in with Claude (beta), since no SDK covers `auth.claude.com`. `AUTH` is `"https://auth.claude.com"`, and `body` stands for the dictionary of authorization values.

```python
response = httpx.post(f"{AUTH}/v1/oauth/par", json=body)
response.raise_for_status()  # on an error, do not redirect the browser

par = {
    "state": state,
    "nonce": nonce,
    "code_verifier": code_verifier,
    "request_uri": response.json()["request_uri"],
}
```

`raise_for_status()` stops the flow before any redirect if the request fails. Run this on every sign-in click and store the resulting dictionary in the user's session.